**Which API key do I use to read a flagged message through Claude's Compliance API?**

None of them. Reading a flagged message through the Compliance API takes an access token instead of a key. This is an exception to the usual pattern, in which the Compliance API uses one of two key types: a Compliance Access Key (`sk-ant-api01-...`, created in claude.ai) or a Console Admin API key (`sk-ant-admin01-...`, created in the Claude Console). If your integration already authenticates with one of those keys for something like the Activity Feed, plan for a different credential at the step that reads the flagged message, and supply an access token there.